`$.prompt.submit`, the call with which a Claude Code mod (a plugin's code) submits a prompt, gained two options in version 2.1.333. With `wait: false`, the prompt enters the running turn at its next step instead of waiting for the turn to end. With `consent`, added together with `next.origin.isByPerson`, a prompt sent in answer to the user's press, typed command or answer counts as a turn the user started.

```
wait: false
consent
next.origin.isByPerson
```